**Robert Ansel on Claude Code at Slack**

Robert Ansel, Staff Site Reliability Engineer at Slack, appears in Anthropic's customer case study on the company. He said that the team uses Claude Code to fix bugs and to help teams move faster. Claude Code is Anthropic's agentic coding tool, which understands a codebase, edits files, and runs commands.